Group sharing for skills is a setting that lets Claude Enterprise organizations share skills with a whole group. According to the Claude changelog, two admin actions must come first: an admin turns on group sharing for skills, and the admin allows sharing with the particular group. After both steps, skills can be shared with that group.